An auction house's bidding assistant on Claude Sonnet 5.6 has a flaky test suite. One test asserts that the sentence before each catalog lookup matches the pattern "Looking up lot" plus a number, and it fails whenever the wording shifts.

The test relies on something the Claude Messages API does not promise. Claude Sonnet 5.6 might use various phrasings and approaches when it explains a tool call, so code should treat that text like any other assistant-generated text and not depend on specific formatting conventions. The lot number belongs in the `input` of the `tool_use` block, the structured part of the response that names the tool and its arguments, and the test should read it there.

If the auction house wants a formal tone in those remarks, the developer can describe it in the system prompt and supply `<examples>` in the prompt. Both guide style and content.